**How to choose a computer use tool version for Claude**

Computer use is a client-implemented tool offered on the Claude API, Claude Platform on AWS, Amazon Bedrock, Google Cloud Vertex AI and Microsoft Foundry. The version to send depends on the model and the platform.

1. Start from `computer_toolset_20260801`, called the toolset below. It is GA and takes no beta header, whereas `computer_20251124` and older versions remain beta on all five platforms.

2. With Claude Opus 5.6 or Claude Sonnet 5.6, send the toolset. Both models reject the earlier tools, and Bedrock is no exception.

3. With Claude Opus 5.5 or Claude Sonnet 5.5, look at the platform. The toolset is the only accepted choice on the Claude API and Google Cloud, while Bedrock still takes `computer_20251124`. Claude Sonnet 5.5 refuses `computer_20250124` on every platform.

4. With Claude Fable 5.2 or Claude Mythos 5.2, the toolset works wherever computer use is offered. These models accept `computer_20251124` on Bedrock alone and never accept `computer_20250124`.

5. Check the other tools that the agent will carry. The client-implemented bash, text editor and memory tools are GA on all five platforms, and async tools are too, for custom tools only.

6. Confirm the model and organization before adding strict tool use. It is GA across the five platforms along with structured outputs, but neither is offered for Claude Fable or Claude Mythos models in a CMEK organization.